**Question:** With web fetch in the Claude Messages API, can I control where fetchable links come from, rather than which domains they point to? And what happens if I set nothing?

**Answer:** The optional `url_sources` object on the `web_fetch_20250910` tool does that. It controls which sources contribute to the set of URLs the tool may fetch. When `url_sources` is omitted, every source contributes. Inside the object, `client_tool_results` covers results from client tools, `server_tool_results` covers results from server tools (only `web_search` and `web_fetch` results ever contribute there), and `user_input` covers URLs in user messages. This `tools` entry makes URLs in user messages fetchable while client tool results add none:

```json
{
  "type": "web_fetch_20250910",
  "name": "web_fetch",
  "url_sources": {
    "user_input": {"type": "all"},
    "client_tool_results": {"type": "none"}
  }
}
```